**Anthropic Java SDK 2.72.0: request option and API additions**

Version 2.72.0 of the Anthropic Java SDK, dated 2026-10-14, added a request option named `followRedirects` to the client. Agents in Managed Agents gained `execution_identity`. The Admin API gained telemetry destinations, together with a test endpoint for telemetry destinations. Spend limit lists gained a new error, `organization_type_not_supported`. Native OpenTelemetry tracing shipped in this version too.